Her second graders have finished exploring and are back on the carpet. Ms. Tran wonders how to close the lesson without simply telling them the answer.

The `k12-lesson-plan-creation` skill in Anthropic's anthropics/k12-teacher-skills repository ends a K–2 science lesson with three phases. In the Sensemaking Discussion (10 min), the teacher uses students' observations as raw material, records emerging ideas on the board, and does not reveal the explanation, because students construct it. In Model/Representation (5–10 min), students draw a model of what they think is happening, covering what they can see and what they can't see but infer. In OSE-confirmed classes, meaning those treated as using OpenSciEd, students update a class consensus model displayed on the wall. The Exit Ticket (3–5 min) is one drawing or oral prompt: "Draw what you think is happening and tell me why."